**Q: Which prioritization methods does Anthropic's Product Management plugin cover for roadmaps?**

RICE and MoSCoW are the two prioritization frameworks named for it. Both belong to `roadmap-management`, one of the seven skills in the Product Management plugin from Anthropic's knowledge-work-plugins repository.

That skill covers three topics in total: prioritization frameworks (RICE and MoSCoW), roadmap formats, and dependency mapping. On the command side, the plugin offers `/roadmap-update` for creating, updating, or reprioritizing a roadmap, and its roadmap planning supports Now/Next/Later, quarterly themes, and OKR-aligned formats.